A company offering Enterprise Frontier Safeguards (EFS, beta) to its customers on Google Cloud can keep its buckets and encryption key with the project that calls Claude, or place them in a different project. In the second layout, both projects need linking, since each project in use must be linked. That happens in the Verification Portal at portal.anthropic.com. Under **Linked accounts**, click **Link account**, choose **Google Cloud**, and type the project ID. After running the displayed gcloud commands, click **I've granted access**, pick **Customer use**, and finish with **Verify**.